**Adding custom headers to the Office add-in's requests**

*I need Claude for Microsoft 365 to send an extra header with its requests. Does Claude for Government support that, and can I view the values later?*

It does, through **Request headers (Claude for Microsoft 365)** on the **Config** page. Headers you enter there are sent by Claude for Microsoft 365, the add-in for Excel, Word, and PowerPoint, with each request it makes to Claude. None are set by default.

You won't be able to read them back in the portal, since headers are hidden after you save them. Hidden in the portal doesn't mean they stay on the server side, though: each member's add-in receives the headers.